# Worked Example: Finding and Changing a String with Managed Agents Tools

Suppose an agent built on Anthropic's beta Managed Agents API needs to rename an identifier from `oldName` to `newName`. Three tools from the `agent_toolset_20260401` toolset cover the job. The file and directory names below are illustrative.

**Locate the text with `grep`.** This tool searches the contents of files for the regular expression in `pattern` and returns the lines that match. The optional `path` sets the directory root for the search. Without it, the search begins at the working directory of the runner; the `glob` tool treats its own `path` the same way.

```json
{ "pattern": "oldName", "path": "src" }
```

**Inspect the file with `read`.** The `file_path` is resolved relative to the runner's working directory, and an absolute path works only when the runner permits it. To see part of the file, `view_range` takes exactly two numbers, `[start_line, end_line]`, counted from 1 with both ends included. This input returns lines 10 through 40:

```json
{ "file_path": "src/main.go", "view_range": [10, 40] }
```

Writing `[10, 0]` would read from line 10 to the end, because an `end_line` of 0 or below means the end of the file. Dropping `view_range` returns the whole file.

**Make the change with `edit`.** The tool replaces `old_string` with `new_string` in the named file. By default `old_string` has to occur exactly once, so renaming an identifier that appears several times calls for `replace_all`:

```json
{
  "file_path": "src/main.go",
  "old_string": "oldName",
  "new_string": "newName",
  "replace_all": true
}
```